**Q: Besides deleting text, what are my options for feeding Claude fewer tokens so it starts answering sooner?**

The Claude API offers three routes:

1. **Trim.** Remove prompt parts the task doesn't use, send images at the resolution the task needs, and use context editing to clear older conversation content on the server.
2. **Defer.** Tool search keeps tool definitions out of context until the model loads them, and skills do the same for instructions.
3. **Make access efficient.** Build tools that return only the needed page or fields, or let code execution query a tabular file in a sandbox.

None of these is a guaranteed win. Each can add a call or add tokens somewhere else, and the model may use turns fetching what it once read inline. Run your eval on each change and keep the ones that pass.